**Q: Claude Code already runs in a container for me. Do I have to pick between that and the Bash sandbox, or can I have both?**

You can have both, since Claude Code's isolation approaches can be layered. Running the built-in sandboxed Bash tool inside a container or virtual machine gives you OS-level command restrictions on top of the outer environment boundary.

Each layer has its own scope. The container or VM encloses the whole Claude Code process, including file tools, MCP servers, and hooks. Inside it, the sandboxed Bash tool, configured with `/sandbox`, restricts Bash, PowerShell, and Monitor tool commands and their child processes. Even with both layers, a session that can reach the network can leak data Claude can read.